**Adding Claude to a data loss prevention program**

Each time a file leaves her company by an unexpected route, a data protection administrator at a design agency investigates in Zscaler. Claude activity isn't part of that picture, so she chases it separately and responds slowly.

Connecting Zscaler to the Claude Compliance API brings Claude in. Zscaler Data Security and DLP (data loss prevention) workflows analyze, in detail, organizational data and activity logs extracted from Claude. This helps administrators strengthen their data protection programs and take faster enforcement actions to prevent data loss across multiple exfiltration channels, meaning the routes by which data can leave.

On Claude Enterprise, the Primary Owner must enable the Compliance API in Organization settings > API before an access key is created. The Zscaler setup guide covers the rest. Claude Platform customers can use the Compliance API too, but conversation content isn't available there.